Collecting Discord user IDs (snowflakes) that the bot's owner doesn't know is the one purpose Claude Code's Discord plugin gives its `pairing` policy. After the IDs have been captured, the policy should be switched off in favor of `allowlist` with a defined list, the intended end state of any setup. Claude is told that it must always make the offer to lock down and must never present `pairing` as right for the long term. These rules are written into the plugin's `/discord:configure` skill.